A workspace that has hit its limit of active API keys produces an HTTP 400 error in the Claude API. The status alone does not separate this from the organization-level limit error, `org_api_key_limit_exceeded`, which also uses 400. The distinguishing part is the code: the `details` field holds a `WorkspaceAPIKeyLimitExceededErrorDetails` object whose `error_code` is `"workspace_api_key_limit_exceeded"`.